**"Adapt content across platforms"**

"Adapt content across platforms" is one of the tasks that Claude Academy suggests trying with Claude. In this task, Claude starts from one piece of content and transforms it into multiple formats. The formats are adapted for different platforms and different audiences. The task appears in the "Try a task" list on the Claude product page.